While testing a news chatbot, QA engineer Sofia asks about technology stocks and finds an article on a different industry among the lookups. She is about to file a bug against the database setup.

The same thing happens in the sample run of the Claude Cookbook tutorial "How to build a RAG system using Claude and MongoDB" (March 6, 2024). The tutorial calls its chatbot a naive RAG system: it embeds the query with a VoyageAI model, runs MongoDB's `$vectorSearch` similarity search with `"limit": 5`, and passes the results to `claude-opus-5-5` as context. That search can return loosely related documents. The query "Give me the best tech stock to invest in and tell me why" also retrieved "3 Millionaire-Maker Hydrogen Stocks to Buy Before the Window Closes".

Sofia can see such matches in Python by calling `response, source_information = handle_user_query(query, collection)` and printing `source_information`, which lists every retrieved article.